**Switched to the session tool runner for Claude Managed Agents (Python). No agent text appears and paused calls just sit there. Bug?**

That is the expected behavior. The runner from `client.beta.sessions.events.tool_runner(...)` executes allowed custom tools, but it sends no tool confirmations and shows none of the agent's messages. Both jobs belong to an event loop that you write and run beside it.

Build that loop on the async client, `AsyncAnthropic`. It sends the `user.message`, reads `agent.message` events for the text, and answers calls whose `evaluated_permission` is `"ask"` with a `user.tool_confirmation` event. That `"ask"` branch must cover `agent.custom_tool_use` as well as `agent.tool_use` and `agent.mcp_tool_use`. The loop only decides on a paused custom call, and the runner does the executing. Use the latest SDK, since an older runner can run a denied call.